**What an InvokeModel request to Claude looks like on the wire**

*Someone writing an HTTP client without an SDK:* I planned to put `model` in the JSON for Claude on Amazon Bedrock. Is that where it goes, and how do I authenticate?

For InvokeModel on `bedrock-runtime`, the model ID belongs in the URL path, and the request is signed with AWS SigV4. The body carries `anthropic_version` set to `bedrock-2023-05-31`:

```bash
curl https://bedrock-runtime.us-west-2.amazonaws.com/model/global.anthropic.claude-opus-5-6/invoke \
  --aws-sigv4 "aws:amz:us-west-2:bedrock" \
  -u "$AWS_ACCESS_KEY_ID:$AWS_SECRET_ACCESS_KEY" \
  -H "x-amz-security-token: $AWS_SESSION_TOKEN" \
  -H "content-type: application/json" \
  -d '{
    "anthropic_version": "bedrock-2023-05-31",
    "max_tokens": 1024,
    "messages": [{"role": "user", "content": "Hello, world"}]
  }'
```

cURL takes the access key ID and secret key through `-u`, while the session token travels in the `x-amz-security-token` header. The `global.` prefix in the path selects the global endpoint.